A round checkbox on a non-fillable PDF form will not be reported as a checkbox by the pdf skill's structure extraction, since the detection recognizes square rectangles only. Two other kinds of element can also drop out of the results: complex graphics (decorative elements or form controls of a non-standard kind) and anything printed faded or in a light color. These gaps are listed as common cases in `skills/pdf/FORMS.md` of the anthropics/skills repository, and they apply to the output of the script `extract_form_structure.py`, which writes `form_structure.json`.